**If canva-creator hands me off to `build-connector`, it writes custom code against my tool's API, right?**

That belief is mistaken. The canva-creator skill in Anthropic's Small Business plugin, which executes a marketing campaign from an approved brief, describes `build-connector` as working in a fixed order. It looks in the connector directory first. If the tool isn't available there, it makes the connection through Zapier. Hand-building against a raw API is ruled out: the skill's wording is "never hand-building against a raw API." So a tool that canva-creator doesn't list gets linked by one of two routes, the directory or Zapier, with the directory always checked first.